A smart home assistant gives Claude a `set_thermostat` function that runs on the developer's own server. Reasoning that Claude must pause while waiting for the device, the developer put the function call in the branch for paused turns. The thermostat never changes.

On the Claude Messages API, a stop to call a tool that the developer runs always has the stop reason `tool_use`, never `pause_turn`. The value `pause_turn` is returned when the server-side sampling loop reaches its iteration limit while running server tools such as web search.

The thermostat logic belongs under `tool_use`, shown here in Python with the developer's own `execute_tool` helper:

```python
if response.stop_reason == "tool_use":
    for block in response.content:
        if block.type == "tool_use":
            result = execute_tool(block.name, block.input)
```

The app then returns each result to Claude in a `tool_result` block.